**A countdown that looks like an attack**

A greenhouse-monitoring agent reads sensor data through tools. Its developer plans to attach "time used so far" and "final step next" notes to whatever each tool returns, so that Claude paces itself.

These notes are signals, counts the model can see: the elapsed time and a last-call message. They are also harness text, written by the code that runs the loop. Some Claude models read harness text placed inside a tool result, or straight after one, as a possible prompt injection, meaning planted instructions.

The behavior differs by model, so before adding any signal on the Claude API, the developer checks Anthropic's migration notes for the target model. For placement, the preferred form is a new message, using a mid-conversation system message where the model accepts one. The eval then shows whether the signal costs quality.